**Q: As a Claude Tag admin, do I have to download network events for the whole organization just to look at one scope?**

No. The Claude Code 2.1.323 changelog announced a Scope filter on the Network events tab of Claude Tag's Activity page. With it, admins can download one scope's events instead of the whole organization's.

That changelog listed another admin-facing addition for Claude Tag. When an admin turns off Claude Tag for the organization, there is now a confirmation step, with a dialog that says what stops.